**Looking up one organization member by ID**

A developer who already holds the user ID of someone in an organization, and wants that person's record, makes one request to the Claude API. The lookup is keyed on the ID, which goes at the end of the URL path. The operation that does this is named Get User, one of the beta organization endpoints, and its method and path are `GET /v1/organizations/users/{user_id}`.